Setup for an MCP tunnel in Claude Enterprise reports `the CA that you supply is not usable` when it refuses your certificate authority (CA). Read the rest of the message, because it names the requirement to meet. Sometimes meeting it takes a new CA. In that case, if no install uses the CA that setup refused, an Owner (Owner or Primary Owner) revokes it first and the new CA is added afterward. The order matters because a tunnel holds two CAs at most.